"Check which pages are open after every click," says the prompt of a plant nursery's restocking agent. It works, but each step costs an extra round trip to the developer's server.

With the browser use tool (`browser_toolset_20260801`), that `list_tabs` call isn't needed. Return a `browser_state` block, your structured report of open tabs, beside the result's text block. The API builds a Tab Context footer from it and appends that after a blank line:

```text
Tab Context:
- Executed on tab_id: tab-1
- Available tabs:
  • tab_id tab-1: "Perennials" (https://example.com/perennials)
  • tab_id tab-2: "Cart" (https://example.com/cart)
```

Rendering is the API's job, so don't paste this text in yourself. The footer is also deduplicated: tab state identical to what was already rendered isn't shown again on later results, which makes sending the block often free of cost. A `zoom` result never gets the footer.